**I want to debug last night's bad output from our app, which calls the Claude API with an API key. Can I look up the exchange in the Compliance API?**

The Compliance API won't have it. Prompt text and model responses from Claude API workloads authenticated with an API key are not included, and neither are prompts and responses from Claude Console. One exception exists: the Safety Cases API returns a flagged message.

The Compliance API's content endpoints, which cover chats, files, projects, project attachments, and local and remote session transcripts, serve Claude Enterprise data only. The Activity Feed is organization-wide, but what it surfaces is administrative and resource events.